A URL such as `https://mcp.example.com/mcp`, public and served over `https` on the default port, is the kind of address needed before agents in Claude Managed Agents can reach a server with their own identity. Streamable HTTP as the transport and an implementation of MCP authorization are also mandatory. Together these are the MCP server prerequisites for accepting workload authorization grants, the beta JWTs that identify an agent and its organization.